The calendar proposal in the happy-path example of the lead-triage skill, part of Anthropic's Small Business plugin, lists open 30-minute slots across the next 2 business days and creates no calendar events. The owner chooses a slot and books it. The sample for lead Sarah Chen reads:

```
Open 30-min slots (next 2 business days):
  • Thu Apr 25 · 10:00–10:30 AM
  • Thu Apr 25 · 2:00–2:30 PM
  • Fri Apr 26 · 9:00–9:30 AM

No events created — pick one and book it directly.
```